**I've always passed a type value when calling the Managed Agents union constructors in Anthropic's Go SDK. Is that still required in v2?**

For five beta constructors, the `type_` argument no longer exists, so remove it from the call. Go SDK v2, which uses Claude API version 2026-10-21, makes required one-value fields constants, and these constructors changed with them:

* `BetaManagedAgentsEventParamsOfUserToolConfirmation`
* `BetaManagedAgentsEventParamsOfUserDefineOutcome`
* `BetaManagedAgentsDeploymentInitialEventParamsOfUserDefineOutcome`
* `BetaManagedAgentsMultiagentRosterEntryParamsOfBetaManagedAgentsAgents`
* `BetaManagedAgentsMultiagentRosterEntryParamsOfBetaManagedAgentsAdvisors`

Watch the spelling of the last two, since it depends on your release. The latest Go SDK drops their final `s`, making them `BetaManagedAgentsMultiagentRosterEntryParamsOfBetaManagedAgentsAgent` and `BetaManagedAgentsMultiagentRosterEntryParamsOfBetaManagedAgentsAdvisor`.